**Why Modernization Programs Stall: The Argument Behind an Anthropic Webinar**

Code modernization is the work of moving legacy code, the older software that an organization still depends on, to a newer system. Anthropic opens its description of the webinar "Modernizing Legacy Code with Claude Code" with a claim about how such efforts usually go: "Most modernization programs stall before the new system ships."

Three reasons accompany that claim. The first is that legacy code is poorly documented. The second is that the people who wrote it have moved on. The third concerns cost: in Anthropic's account, merely understanding what the old code does can be more expensive than rewriting it. All three reasons concern knowledge of the existing system, whether that knowledge is missing from the documentation, gone with the original authors, or costly to recover.

Anthropic's position is that agents alter this picture, which it states in three words: "Agents change that." The webinar takes up the claim through live demos in which Claude Code modernizes real codebases. Two Anthropic teams present the session, Applied AI and Claude Code, and it is offered on demand.

The listed topics follow the same line of argument. The session addresses why modernization programs fail and what is different when agents do the work. It also shares lessons from real-world enterprise modernization programs, and those lessons include programs in regulated industries.